# How to roll out Claude Desktop on third-party inference with an MDM

Claude Desktop on 3P (third-party inference) runs on your organization's own inference provider. In an MDM (mobile device management) deployment, you build a configuration in the app's configuration window, export it, and push it to enrolled devices. These steps pick up after the export.

1. **Get the host list.** The hosts that the app contacts vary with the configuration you built, so take the allowlist from the **Egress** section of the configuration window. Do this before any device receives the rollout.
2. **Open the perimeter firewall.** Allow every host on the exported list. That list can leave out some hosts, so add the ones required by the features you turn on. Include `downloads.claude.ai`, which Claude Desktop requires under every configuration. The one exception is a device installed with the offline installer variant.
3. **Push the configuration.** Send the exported configuration through your MDM. For macOS and Windows devices, keep all of a device's managed keys together in a single location, and prefer the machine location: a machine profile on a Mac, machine policy on Windows.
4. **Distribute the installer.** Use your standard software-distribution mechanism to put Claude Desktop on the enrolled devices. If your Mac users have standard accounts, choose the `.pkg` of Claude Desktop 7.37095.0 or later, which lets updates install without an administrator prompt.
5. **Check a first launch.** When the app starts, it reads the managed configuration and detects the inference provider and credentials you configured. The sign-in screen then gives the user the option to start in Claude Desktop on 3P.